**`validate_json`**

`validate_json` is the Python function that the Claude Academy course "Claude with Google Cloud's Vertex AI" uses in its code grader to check whether a model's output is valid JSON. It strips the text, passes it to `json.loads`, and returns 10 when loading succeeds. If `json.JSONDecodeError` is raised, it returns 0.

```python
import json

def validate_json(text):
    try:
        json.loads(text.strip())
        return 10
    except json.JSONDecodeError:
        return 0
```